**Questions and answers about Manager 11 and Rye Smith**

**Which Code with Claude session deals with a football management game?**
The session on Manager 11 does. It is presented as one founder's account of using AI to take a game all the way from a vision to a product that shipped.

**Who is that founder?**
The founder is Rye Smith of Spruik Co., who conceived Manager 11.

**How old is the idea behind the game?**
Smith first imagined Manager 11 as a teenager. For years after that, it was something Smith kept going back to.

**What part did Claude play?**
According to the session description, Claude is what made the game real after those years of returning to it. The same description calls Manager 11 "a complex, living game" and calls the session an "honest story" of how it was built.

**Does the session cover design or engineering?**
It covers both. On the design side, it addresses the UI/UX decisions, that is, the user interface and user experience choices made for Manager 11. On the engineering side, it addresses the technical engine that sits beneath the game.

**Is the experience of working with Claude discussed?**
Yes. A third stated topic, alongside the design decisions and the engine, is what it feels like to build with Claude from one day to the next.